Claude Tag, Claude working in a Slack workspace, accepts attached files within these limits:

- Images: up to about 3.75 MB each
- PDFs: up to 5 MB each
- Other files (spreadsheets, code, archives, documents): up to 100 MB each
- Number of files: up to 5 per message

If a message carries more than five files, Claude ignores any beyond the fifth.